# Two Families of Artifacts in Claude Desktop on 3P

Claude Desktop on 3P (the app's third-party mode) controls artifacts through managed-configuration keys that an administrator sets. The keys treat two families of content separately: designs and slide decks on one side, and live artifacts, which are interactive pages, on the other.

## Designs and slide decks

The boolean `artifactsEnabled`, shown in the app as "Allow Artifacts" and available since version 4.16336.0, lets users open and change designs and slide decks. It does not let them create anything new. Creation has its own pair of booleans, both also available since 4.16336.0:

- `artifactsDesignEnabled` ("Allow Design") permits new designs while Artifacts is on.
- `artifactsSlidesEnabled` ("Allow Slides") permits new slide decks while Artifacts is on.

An administrator can turn on one of these or both. With Design off, existing designs can still be opened and changed, and the same is true of existing decks with Slides off. The outcome differs when `artifactsEnabled` itself is off or unset: designs and decks already on the device cannot be opened, although they are not deleted.

## Live artifacts

On a device, live artifacts do not depend on `artifactsEnabled`. Their key is `liveArtifactsEnabled` ("Allow Live Artifacts"), a boolean available since version 18.57950.0, which lets Claude save interactive pages on users' computers. It covers pages made in chats, in tasks, and in Code sessions. While it is off, Claude can neither make nor change a live artifact, and users see only a saved preview of each page, if one exists.

An organization that wants to stop both families on its devices therefore needs two settings, because turning off `artifactsEnabled` leaves live artifacts untouched.